**Q: My plan is to fetch Cowork scheduled task transcripts from the Compliance API only when someone asks for them. Any reason not to go on demand?**

Yes: the transcripts may be gone by the time of the request. A user can delete a scheduled task at any time, and doing so deletes the sessions that its runs started. The Compliance API can't recover them, and its Activity Feed records neither the task deletion nor the session deletions.

Run an export on a regular schedule for the transcripts that you must keep. A Claude Enterprise organization finds cloud runs of Cowork scheduled tasks in the remote session list, using a Compliance Access Key with the `read:compliance_user_data` scope, and retrieves each transcript while the session still exists.